**Broken settings messages in a `claude -p` run**

`These settings files have errors`, `did not load, so nothing in them is in effect`, and `These settings entries were skipped` are the messages Claude Code uses to report broken settings in a run started with the `-p` flag. The first flags files that contain errors. The second says that the files did not load and none of their settings apply. The third refers to entries that Claude Code skipped.